**Q: Where's the dashboard for Claude Code usage? And does it show the same thing for every plan?**

There are two Claude Code analytics dashboards, and their contents differ. Organizations on Claude for Teams or Claude for Enterprise use claude.ai/analytics, which shows adoption and contribution metrics along with a leaderboard. Organizations that use Claude Code through Claude Console go to platform.claude.com/claude-code, which shows per-user usage and spend metrics. So a Console administrator can read per-person spend on the dashboard itself, while a Teams or Enterprise administrator gets per-user usage and spend numbers from the spend report in the organization's analytics settings.